**Q: For one Claude Code run, I'd like shorter answers in a particular tone. My understanding is that appending to the system prompt covers only that run. True?**

A: True. Appending the system prompt is done by passing a CLI flag at session start, and it applies only to that invocation. Anthropic lists tone, response length and formatting preferences as the uses it suits, so your case fits.

The appended text is never compacted, so it stays in place when Claude Code compacts a long conversation. Anthropic's June 18, 2026 article on steering Claude Code rates the context cost as moderate, noting that the text is cached after the first request in a session.